Dozens of corrections pile up under an automated assistant's comments in a documentation team's repository. The team's editor asks who, or what, is supposed to read all of them and turn them into better instructions, and whether that has to happen after every single task.

In the self-improvement loop that Warp built on the Claude Platform, as described on August 26, 2026, this job belongs to the outer skill, also called the improver skill. It functions as an observer agent and runs on a schedule rather than once per task. Each run pulls the human feedback that has accumulated, compares what the working agent suggested against how humans responded, and proposes a small, focused edit to the base skill. The base skill, or inner skill, is the file holding the domain knowledge and instructions that the working agent uses.